**`disabledBuiltinTools`: open conversations and name warnings (Claude Desktop)**

`disabledBuiltinTools` changed in two ways in Claude Desktop v2.37337.1 (2026-10-13). First, a `WebFetch` entry or a bare `Bash` entry added by device management began to also apply to Cowork and Chat conversations that were already open. Second, a tool name spelled with underscores or hyphens raised a configuration warning.